**Building a throttler. Which response headers tell me when Priority Tier tokens reset, and when does the Claude API send them?**

You get them when a request uses `service_tier="auto"` with a model for which you have a Priority Tier commitment (existing commitments only; service tiers are legacy). There are six, with limit, remaining and reset values for input and for output:

```text
anthropic-priority-input-tokens-limit: 10000
anthropic-priority-input-tokens-remaining: 9618
anthropic-priority-input-tokens-reset: 2025-01-12T23:11:59Z
anthropic-priority-output-tokens-limit: 10000
anthropic-priority-output-tokens-remaining: 6000
anthropic-priority-output-tokens-reset: 2025-01-12T23:12:21Z
```

The two `-reset` headers hold timestamps, not a number of seconds, so parse them as dates. Input and output can reset at different moments, as in this example, so your throttler should track each separately.